`MCP_DISCOVERY_CACHE=1` changed meaning for Claude Code cloud sessions in version 2.1.285 (September 29, 2026). When it is set in the cloud environment's variables, rather than in a settings file, it reuses your connectors' tool lists after a session restart. Other MCP servers are no longer cached and connect at startup.

```
MCP_DISCOVERY_CACHE=1
```